**Cross-region inference profiles with Bedrock**

Cross-region inference profiles are used automatically by Amazon Bedrock for certain models when the Claude Code Base Action, Anthropic's GitHub Action for running Claude Code, authenticates through Bedrock. The behavior comes with a requirement on the user's side. For a model that goes through such a profile, you need to request access to the Claude models in all regions that the inference profile uses, and that access has to be granted.